`ImageBlockParam` is the content block type that the Anthropic Rust SDK uses when a message to Claude refers to an uploaded image. Its `from_file_id` constructor takes the ID of a file in the Files API. It stands in for the document constructor, which handles uploads such as PDFs and looks like this:

```rust
DocumentBlockParam::from_file_id(&file.id).into()
```

When the uploaded file is an image, the message calls `ImageBlockParam::from_file_id` with the file's ID in that position.